**Forum thread: in what order should my provisioning script attach the CMEK key?**

**Question.** My script sets up new Claude Platform workspaces. Our customer-managed encryption key (CMEK) lives in AWS KMS, and its policy allows only listed workspaces. I planned to create each workspace with the key already attached. Is that right, and where does the script get the ID for the list?

**Answer.** Reverse that part of the plan. A workspace-limited policy recognizes a workspace by its compartment ID, and any workspace whose ID is not under `kms:EncryptionContext:anthropic:compartment_uuid` is unable to use the key. The policy therefore has to know the ID ahead of the attachment. For a brand-new workspace, run four stages:

1. Create the workspace with no key.
2. Call the Get Workspace endpoint and read `compartment_id` from the response.
3. Put that value into the key policy.
4. Attach the key to the workspace.

Stage 3 edits the `Condition` block of the `AllowAnthropicCMEKCrypto` statement, which takes two kinds of values from you:

```json
"Condition": {
  "StringEquals": {
    "kms:EncryptionContext:anthropic:org_uuid": ["<ORGANIZATION_UUID>"]
  },
  "StringEqualsIfExists": {
    "kms:EncryptionContext:anthropic:compartment_uuid": ["<COMPARTMENT_UUID>"]
  }
}
```

`<ORGANIZATION_UUID>` becomes your Anthropic organization ID. `<COMPARTMENT_UUID>` becomes the compartment ID of every workspace that uses the key. Have the script add the new ID to the IDs already in the list instead of overwriting them, since a workspace that drops out of the list can no longer use the key.